Leila is happy with her everyday model in Claude Code, but tonight she faces a tangled refactor and wants to attempt it on Opus. Tomorrow's sessions should start the way they always do.

Starting Claude Code with the `--settings` flag does this. The flag passes a settings key as JSON for the session being launched, without saving it:

```bash
claude --settings '{"model": "claude-opus-5-5"}'
```

The command starts one Claude Code session on Opus, model ID `claude-opus-5-5`, and leaves her default model unchanged. Claude Code applies the value above her user, project, and local settings files and below managed settings from her organization.

Choosing the model with `/model` inside a session would behave differently, because `/model` saves the value as the default for new sessions unless she presses `s` on the model's row.